**Matching batch responses to their requests**

When many requests are submitted together, each response has to be traced back to its request. The Claude Cookbook's October 8, 2024 tutorial on the Message Batches API handles this by naming every request, for example `multi-turn` or `image-analysis`, and reading the same name on the result. Every result reports its outcome separately in `result.result.type`, with `succeeded` as one value. The field that carries the name in both places is `custom_id`, shown here with the beta namespace of the Anthropic Python SDK.

```python
import anthropic

client = anthropic.Anthropic()

# batch_id is the ID of a batch that has ended
outcomes = {}
for result in client.beta.messages.batches.results(batch_id):
    outcomes[result.custom_id] = result.result.type
print(outcomes)
```